"A free second brain for work" is how one plugin on the Claude marketplace is described in its listing. The work in question is knowledge work, with inputs such as meeting transcripts, docs, tickets and email. The plugin carrying that description is Unpaid Intern, and its page sits at claude.com/marketplace/plugins/unpaid-intern.